**Phished connector: create tools for simulation and branding content**

The Phished connector for Claude is a Claude Marketplace listing that connects Claude to a user's Phished tenant, their own Phished environment. Four of its tools create simulation and branding content in that tenant:

- `create-simulation-template`
- `create-landing-page`
- `create-email-branding-template`
- `create-button-response`

As the names indicate, these tools produce a simulation template, a landing page, an email branding template and a button response respectively.